**Identifying groups, users and plugins when scoping plugin analytics**

A user who belonged to an RBAC group for only part of a UTC day still counts toward that group for the day, because the Claude API's plugin analytics attribute by time of usage. The group can be given as a bare UUID or as the tagged `rbac_group_...` id that responses and the spend-limits API emit. A member is given by the tagged `user_...` id from responses, and letter case is ignored in plugin names. These are the `rbac_group_id`, `user_id` and `plugin_name` dimensions of `filter[]` on `GET /v1/organizations/analytics/plugins`.